Deep research tools spawn several research agents and run for an extended time, so their ideal setup has two parts: deterministic polling of the tool call's state, and a notice to the model once the result exists. Together these let the result be fetched right away and removed from the server. In the Model Context Protocol (MCP), the polling part was supported by SEP-1686, the Tasks proposal of 2025-10-20. Notifying the model remained the host application's job.